A bakery chain's ordering bot runs on Claude, and its developer already has an eval script written months ago. He wants to keep using it while tuning the prompt round by round, and asks what he would have to verify himself.

The comparison point is `runner-scaffold.mjs`, the eval runner scaffold used in the `/claude-api` eval workflows. It asserts two things by default: which model actually served the requests, and that request retries back off with jitter and are counted. A user-supplied runner gets no such assumption, so both checks have to be made against it before the first round.

For the first check, he runs one smoke case and reads `model` from the response, not from his config. For the second, he confirms that his script backs off between attempts with jitter (a random variation in the delay) and counts each retry instead of absorbing it.